In her notebook the review agent ran without trouble, but a data scientist's attempt to run the same reviewer from cron fails on an import. She had installed the SDK once with `%pip install` and assumed that was enough.

A notebook's `%pip install` reaches only the notebook's own environment, and cron runs whichever interpreter the command names. For `scheduled_review.py`, the Claude Cookbook's scheduled repository reviewer on the Claude Agent SDK for Python, the service directory (the folder the script runs from) needs its own virtual environment with the SDK in it:

```bash
sudo mkdir -p /srv/reviewer && sudo chown $USER /srv/reviewer && cd /srv/reviewer
python3 -m venv .venv
.venv/bin/pip install "claude-agent-sdk>=0.2.140"
cp /path/to/scheduled_review.py .
```

She should also check the version of `python3` before creating the environment. It must be 3.11 or later, because an older interpreter fails at the script's first import. The cron command then calls `.venv/bin/python`.